**The Plugin Within Plugin manifest**

In the "Plugin Within Plugin" pattern, which nests a core directory and optional extensions inside one Claude Code plugin, the `plugin.json` manifest lists each nested command directory in its `"commands"` array. The plugin-structure skill (plugin-dev plugin, anthropics/claude-plugins-official) shows the core path followed by one path per extension:

```json
{
  "commands": [
    "./core/commands",
    "./extensions/extension-a/commands",
    "./extensions/extension-b/commands"
  ]
}
```